The "Virtual Agent 5-Minute Runbook" is a file at `skills/virtual-agent/RUNBOOK.md` inside the Zoom plugin, which sits in the `partner-built` folder of Anthropic's GitHub repository anthropics/knowledge-work-plugins. It is a checklist for Zoom Virtual Agent integrations, divided into five parts: credentials and product access, browser or WebView readiness, lifecycle order, native bridge (Android/iOS), and drift check. The Zoom plugin as a whole is a Claude plugin for planning, building and debugging Zoom integrations.